On a Tuesday, the snapshot tests for a weather-briefing generator start showing small wording differences. Nobody has changed the prompts, and the Claude API requests have named `claude-opus-4-6` for months. The on-call developer begins drafting a report that the model was retrained.

Retraining is not the explanation, because the weights behind a given Claude model ID are fixed. What can change over time is the serving infrastructure, meaning the components that surround the model. The request router, the safety classifiers and the sampling logic are examples.

Updates to those components occasionally lead to minor differences in observable behavior while the ID and weights stay the same. When a model ID that used to be stable, like Claude Opus 4.6's here, starts behaving unexpectedly differently, an infrastructure update is the most likely cause. An updated model version would have arrived under a new ID.